Nadia is building a review screen that shows what an agent proposed once it finishes planning. She has been scraping chat messages to find the proposal text, and the scraper often grabs the wrong paragraph.

In the TypeScript Agent SDK, the `ExitPlanMode` tool returns the plan state after exiting plan mode as structured data. Two fields are always present: `plan`, which is a string or `null`, and the boolean `isAgent`. The rest are optional: the strings `filePath` and `requestId`, and the booleans `hasTaskTool`, `planWasEdited` and `awaitingLeaderApproval`.

Since `plan` may be `null` and the optional fields may be missing, her screen has to handle both cases:

```typescript
function show(out: ExitPlanModeOutput) {
  console.log(out.plan ?? "No plan text");
  if (out.filePath) console.log(out.filePath);
  if (out.planWasEdited) console.log("Edited");
}
```